Three Docker hosts carry the link between Claude and a regional food bank's pallet-tracking server. A volunteer coordinator made one successful request, and the developer is ready to tick off all three machines.

With a Claude Enterprise MCP tunnel on several clusters or hosts, one call isn't a complete test. Read the `mcp-proxy` log on each host within 2 minutes of a call, from that install's deployment directory:

```bash
docker compose logs --since 2m mcp-proxy | grep "request completed"
```

Ask the coordinator, as a member of the organization, to repeat the tool call in claude.ai until every host shows a new `request completed` line. On each line, match `request_host` to the connector's hostname and look for `status` `200` or `202`. There is one exception: when the procedure you're following names the install to test, test that install.